A bioinformatics trainee has merged single-cell samples from several sequencing runs into one object. She asks her mentor whether to feed every gene into the integration model or narrow the list first, and how to account for the separate runs.

The scvi-tools integration reference (`scrna_integration.md`) in Anthropic's bio-research plugin narrows the list before training scVI, its unsupervised batch correction model. It selects highly variable genes (HVGs) with batch taken into account:

```python
sc.pp.highly_variable_genes(
    adata,
    n_top_genes=2000,
    flavor="seurat_v3",
    batch_key="batch",
    layer="counts"
)

adata = adata[:, adata.var["highly_variable"]].copy()
```

Here `sc` is scanpy and `adata` is her combined dataset. The call asks for the top 2000 genes using the `seurat_v3` flavor. Setting `batch_key="batch"` makes the selection consider batch, and `layer="counts"` points it at the stored raw counts. The final line subsets `adata` to the genes flagged in `adata.var["highly_variable"]`.